An accountant has spent too many evenings hunting for the reason a forecast's assets and liabilities would not line up, or why formulas were pointing back at themselves. Before trying a new modeling tool, she asks which errors it looks for without being told.

The `creating-financial-models` skill, a custom skill for Claude in Anthropic's claude-cookbooks repository, states that its model automatically performs five quality checks:

1. Balance sheet balancing checks
2. Cash flow reconciliation
3. Circular reference resolution
4. Sensitivity bound checking
5. Statistical validation of Monte Carlo results

The first and third items cover her two complaints: the balance sheet that does not balance and the circular references. The second reconciles cash flow. The last two concern the skill's sensitivity analysis and its Monte Carlo simulation, which runs thousands of scenarios with probability distributions.